A property-research startup runs long agent jobs on Claude Managed Agents. Worried that one job might run up a large bill, the developer wrote a watchdog script that estimates spend and kills anything that looks expensive.

A session budget replaces that script. It is a hard cap on what a single Managed Agents session can spend, priced at public list rates. The amount is given in cents, so "500" means $5.

When a session reaches its budget, it pauses with the `budget_reached` stop reason instead of starting new model requests. The developer can watch for that stop reason and decide whether the job deserves more money, because changing or removing the budget resumes the session. Deployments accept the same budget and apply it to each session they start, so jobs launched that way are capped one by one.